Cutting off Claude's use of a Google Cloud identity takes effect in about a minute, covers both existing and new threads, and drops the connection from its bundle. It does not invalidate a Google credential that an earlier exchange already produced; Google honors that credential until its expiry. In Claude Tag, an admin does this on the **Federated agent access** page: find the identity in the **Cloud roles** table, click **Remove** in its row, and confirm with **Remove role**.